**Q: I figured that leaving compaction at its default means only the odd request crosses 100,000 tokens. Is it really that rare?**

It was a third of replies in Anthropic's October 21, 2026 test. Threshold compaction on the Messages API waits by default until the prompt reaches 150,000 tokens before summarizing, while Claude Haiku 5.5's long context prices apply to prompts over 100,000. Requests between those two sizes pay the higher prices.

At the default trigger, 15 of the 45 replies in each Claude Haiku 5.5 session had prompts over 100,000 tokens. Those sessions used a 5,000-token system prompt and added 10,000 tokens of filler with every user turn, with one-word assistant turns, so check the share against your own turn sizes.